Aisha administers the software for an architecture studio, and she is the person who brought Claude into the studio's Slack. A project manager stops by to ask whether Claude can be connected to anything else, or whether the first installation is all there is.

The product in question is Claude Tag, which lets team members tag Claude in Slack and hand it work. Claude Tag allows connections to be added to it, so Aisha can tell the project manager that the answer is yes. The reference guide for this is called "Add connections" and is published on claude.com. It is listed alongside other Claude Tag references, including "Set up Claude Tag" and "Security and data handling", which an administrator like Aisha can also consult.